**What counts as a failed plugin eval suite**

A low score is only one way for a Claude Code plugin eval to fail. An invalid option, an empty search for cases, a case file that won't load, a run that can't start or ends on an API error, a `--json` write that fails, or an inability to ask for trust of the plugin directory all fail it too. Each of these, like a case under `--threshold`, makes `claude plugin eval` exit 1. It exits 0 only when all cases meet the threshold and nothing else failed. Claude Code v2.1.269 or later is required.